A Safety Notice of kind `response_requested` asks your team to respond to a Safety Case, but it isn't a dependable reminder. In Anthropic's beta Safety Cases API (Compliance API), a Safety Case that has no file in your Case bucket, the bucket in your own cloud account where Anthropic can write Safety Case files, gets no automatic reminder. Your team still has 7 calendar days to respond. Poll for Safety Cases regularly, and keep track of the open ones yourself.